**My habit with any failed Helm deploy is to uninstall and start over. Does that work for the MCP tunnel chart in Claude Enterprise?**

Only for a failed first install. Check the history:

```bash
helm history mcp-tunnel -n mcp-tunnel
```

If it shows only a failed revision 1, uninstall and then install the chart again:

```bash
helm uninstall mcp-tunnel -n mcp-tunnel
```

That command keeps the `mcp-tunnel` Secret, which can hold a certificate authority (CA) already on the tunnel, so don't delete it yourself. When an upgrade failed, leave the release installed and run the same `helm upgrade` again. Use your install's name in place of `mcp-tunnel` if it has another one. A research preview tunnel follows these steps only on release 3.0.0 or later.